# How the lead-triage skill ranks a short list of leads

Anthropic's Small Business plugin, kept in the `anthropics/knowledge-work-plugins` GitHub repository, includes a skill called lead-triage. Its happy-path reference example uses sample leads to show a triage in which a small business owner's leads are ranked by priority score against the owner's ideal customer profile (ICP), the description of the kind of customer the owner wants. The sample owner's ICP is SaaS companies with 10–50 employees.

List size decides how much is displayed. The skill applies a "≤10 rule": when there are 10 or fewer leads, all of them appear in the ranked output. The sample list has 7 leads, so all 7 are shown.

Every entry in the example has the same parts, visible in the top-ranked lead:

```
1. Sarah Chen · Acme SaaS · Score: 78
   Last activity: 2 days ago (email reply)
   Sarah replied asking about API limits — evaluating for a 22-person team.
   Strong ICP fit. Lead is 12 days old (prime window). Open with her API
   question; offer a 20-min demo to walk through limits live.
```

The first line carries the contact's name, company and numeric score. The second reports the last activity, with the number of days since it happened and its type, such as email reply, site visit or email open. A short note on context follows, covering matters such as ICP fit or lead age, and the entry ends with a recommended next step.

Lead age works as a timing signal in the example. Sarah Chen's lead is 12 days old and is labeled "prime window." The third-ranked sample lead, Priya Nair of BuildFast, is 18 days old and is described as "approaching stale."